An accountant is building a skill that formats monthly expense summaries. He has a set of statements that each result should satisfy, and after the test prompts run he wants each result checked against them. He asks which part of Anthropic's skill-creator covers that checking.

The answer is `agents/grader.md`. In the skill-creator skill, part of the `anthropics/claude-plugins-official` repository on GitHub, this file describes how to evaluate assertions against outputs. The assertions are the statements to be checked, and the outputs are what the test runs produced.

The file is one of three in the skill's `agents/` directory, which holds instructions for specialized subagents. SKILL.md directs Claude to read the file when it needs to spawn the grading subagent. The JSON structure for grading.json is documented separately, in `references/schemas.md`.